**Q: A colleague told me the portfolio-rebalance-review skill writes a compliance memo for every rebalance, not just the big ones. True? And what goes in it?**

True. Step 5 of the skill, part of Claude for Financial Advisors, gives every rebalance a rationale memo for the compliance file as a books-and-records item. Claude is told to read `templates/rebalance-rationale-memo.md` in the skill's folder first and to keep its section headings and line labels as written.

The memo must state the client objective or IPS (investment policy statement) reference, what drifted and why, what is being changed and what each change addresses, and the tax impact considered. Where the household has no tax-advantaged accounts, the memo says so.